Per-workspace permissions exist on one of two clouds where the provider's IAM governs access to Claude workspaces. Allowing or blocking access to an individual workspace is possible on Claude Platform on AWS, through an IAM policy that names it. On Claude Models on Google Cloud (Anthropic managed), tenants whose workspaces share a project are not separated, and neither are their custom Skills (uploaded Agent Skills). The cause is the IAM role, which covers all of that project's workspaces.